**Worked Example: Printing Tool Input Fragments with the Python SDK**

A developer wants to watch a tool's input arrive piece by piece from the Claude API. Fine-grained tool streaming does this: it forwards the input as Claude generates it and skips server-side buffering and JSON validation. The tool opts in with `eager_input_streaming`.

```python
import json
import anthropic

client = anthropic.Anthropic()
raw_input = ""

with client.messages.stream(
    model="claude-sonnet-5-6",
    max_tokens=1024,
    tools=[
        {
            "name": "save_note",
            "description": "Save a note",
            "eager_input_streaming": True,
            "input_schema": {
                "type": "object",
                "properties": {"text": {"type": "string"}},
                "required": ["text"],
            },
        }
    ],
    messages=[{"role": "user", "content": "Save a note on sourdough baking."}],
) as stream:
    for event in stream:
        if event.type == "content_block_delta" and event.delta.type == "input_json_delta":
            print(event.delta.partial_json, end="")
            raw_input += event.delta.partial_json

try:
    parsed = json.loads(raw_input)
except json.JSONDecodeError:
    print(f"Invalid tool input: {raw_input}")
```

The single `raw_input` string assumes one tool call. With several calls, keep one string per `event.index`. The `try` block matters because the fragments were never validated, and a `max_tokens` stop can cut the parameter short.

**The model.** The request names `claude-sonnet-5-6`, but nothing about the feature requires it. Fine-grained tool streaming is offered on every model, so `claude-opus-4-8` or `claude-haiku-5-5` would also qualify.

**The API.** `client.messages.stream` is a Messages API call. That API is the one that supports the feature, with the status Available across all models.

**The endpoint.** The feature's data handling statuses cover `/v1/messages`. On that endpoint it is eligible for zero data retention (ZDR), although restrictions apply to Covered Models, and it is eligible for HIPAA readiness as well.